**Batch shows `'ended'`. Can I read `message` off every entry?**

*Using Message Batches through the Anthropic TypeScript SDK. I took `processing_status === 'ended'` to mean each request has an answer, so I dropped all checks.*

Put one check back. The `'ended'` status indicates that the batch has been processed and its results can be accessed. Each entry still has its own `result.type`, so test for `"succeeded"` before reading the message:

```typescript
const results = await client.messages.batches.results(batch.id);
for await (const entry of results) {
  if (entry.result.type === "succeeded") {
    console.log(entry.result.message.content);
  }
}
```

`batch` is the object returned by `client.messages.batches.create()`. Await `results()` with its `id`, loop over the entries with `for await`, and find the content at `entry.result.message.content`.